**How a back end gets a connection ID and OAuth tokens for a customer**

A connection ID and OAuth tokens arrive at the end of a three-step flow, when your back end verifies the callback's `state` and `iss` and trades the code at `auth.claude.com`. It then saves both. Before that, the customer clicked a link button, which led your back end to send a pushed authorization request and redirect the browser for approval. The earliest step is the one-time creation of a user profile (your record for the customer), whose ID you keep. This sequence is how Claude Platform links a customer for Linked billing, which is in beta.